**What time window does `workers_polling` cover?**

*Terse one: self-hosted Managed Agents stats, `workers_polling`. All workers ever registered, or recent ones only?*

Recent ones only. In the work queue stats of a self-hosted Claude Managed Agents environment (beta), `workers_polling` is the number of workers that have polled in the last 30 seconds. A worker whose latest poll is older than that isn't counted.

That short window makes it the field to use for liveness alerts. Backlog has its own field, `depth`, which counts items waiting to be claimed. Both come from `GET /v1/environments/{environment_id}/work/stats`. If you read the value through an SDK, Java and PHP name it `workersPolling`, while C# and Go name it `WorkersPolling`.